**Jest support in the Anthropic SDK for TypeScript**

The Anthropic SDK for TypeScript supports Jest, the JavaScript testing framework, at version 28 or greater, provided that the tests run in Jest's `"node"` environment. Jest's `"jsdom"` environment is not supported at this time. Both conditions apply together: test code that loads `@anthropic-ai/sdk` needs a Jest version of at least 28 and the `"node"` environment to be in a supported setup.